# The Claude Tag gateway connection check

When an admin connects a custom gateway in the Claude Tag console, the console runs a connection check, which the code of the Claude Tag gateway sample (anthropics/claude-tag-wif-gateway-sample) calls the registration test. The check posts to the gateway address twice, each time with an empty body. The first kind of probe carries a token for a control agent in the customer's organization and must receive a 2xx response. The second carries a token whose subject names another organization and must receive 401 or 403.

In the sample, the readiness route answers these probes. `GET /` and `POST /` apply the same token validation and principal mapping as every other route: a mapped agent gets `{"ok": true}`, a valid token with no mapping gets 403, any other token failure gets 401, and an unfetchable issuer key set produces 503.

Two configuration points are also required. First, the audience is the gateway's https root URL, with no path or query string, and the probes go to that address itself. The console accepts only this form even when the check is skipped, an option meant for a gateway not yet reachable from the internet.

Second, the config needs a `principals` entry for the Control subject shown in the **Connect a gateway** dialog. This reserved test agent is the same in every organization and sits under the organization's prefix:

```
wimse://identity.anthropic.com/org/<YOUR_ORG_ID>/agent/cagt_01YcVfxkQb6JRzqk5kF2tNLh
```

The entry has `allowed_services: []`, so the control token maps to a principal yet reaches no service. The example config includes it with a placeholder organization ID, which must be replaced. If the entry is missing, the control token gets 403 and the check reports that the gateway rejects everything. An `organization_principals` entry never matches the control agent, so the exact pin remains necessary alongside one.